**The seven `error_code` values versus a 400**

`error_code` reports why a consultation failed in the Claude API's advisor tool (beta). It takes one of seven values: `overloaded`, `unavailable`, `too_many_requests`, `execution_time_exceeded`, `prompt_too_long`, `model_not_found` or `max_uses_exceeded`, the last meaning that the tool's `max_uses` cap was passed. The code travels in `advisor_tool_result_error` content within the `advisor_tool_result` block:

```json
{"type": "advisor_tool_result_error", "error_code": "max_uses_exceeded"}
```

An invalid pairing of executor (request `model`) and advisor (tool `model`) is reported differently: the request fails with `400 invalid_request_error`.